**Q: Claude Code won't load my privacy settings. Is there somewhere else I can get to them?**

Yes, you can reach them on claude.ai. When Claude Code displays `Unable to fetch your privacy settings at this time`, open the privacy settings page directly:

https://claude.ai/settings/data-privacy-controls

The message says only that Claude Code couldn't retrieve the settings at that moment, and the claude.ai page is the place to go instead. The same advice applies whether you run Claude Code in the CLI, the Desktop app or a cloud session, since all three wrap the same CLI.